Jack Hutton, Principal Product Manager for Amazon Q in Connect, offered a forecast on Anthropic's customer support solutions page. He said: "Businesses will use generative AI, Q included, to tackle ambiguous and highly-fluid self-service use cases." In his view, this frees human agents to concentrate on complex issues requiring expertise, which enhances both customer satisfaction and employee development.